**Q: Beyond sorting licenses into categories, does the ip-legal `oss-review` skill call out any tricky packages? We have a big, old dependency tree and I'm nervous about surprises.**

Yes. The skill, in Anthropic's claude-for-legal repository, tells Claude to flag four kinds of packages:

- **Dual-licensed packages**, because the license the team chooses may change its obligations.
- **Deprecated packages** that are no longer maintained, along with the question of whether a supported replacement exists.
- **Packages with copyleft in their own tree**, where the top-level license is permissive but a transitive dependency is copyleft.
- **Packages that changed license recently**, with Redis, MongoDB, Elastic and HashiCorp as the named examples. For these, the check is that the pinned version is under the license the team thinks it is.